**A normal finish with nothing in the thinking block**

A request to Claude Sonnet 5.6 asks for thinking summaries, completes normally, and still contains a thinking block with no text. Claude Opus 5.6 can do the same. Setting `display` to `"summarized"` doesn't rule this out on either model. Keep the block in the conversation and return it as you would any other, because the presence of a signature makes it valid. To learn whether a refusal or the output limit ended the reasoning early, read the stop reason.